"Where do I even get the credential for this?" asked Devon, a freelance developer building a recipe app, after finding that his sample code had an empty slot where a secret string was supposed to go.

The string he needs is an API key, and it comes from the Claude Console. To create an API key for the Claude API, Devon logs in to his Claude Console account and creates the key there. He needs it because requests to the Claude API require a valid API key.

Creating the key is also the first of three steps for programmatically verifying a connection to the Claude API. Once Devon has it, he uses the key to make a test request, for which Anthropic's Getting started documentation offers an example, and then checks whether that request succeeded.